**Incident review: two gaps in a text editor tool handler**

*Background.* An internal service gives claude-sonnet-5-6 the text editor tool (`str_replace_based_edit_tool`) through the Claude Messages API. This tool is client-side: Claude sends `view`, `str_replace`, `create` and `insert` commands, and our handler carries them out on our own machines. Both faults were therefore in our code.

*Gap one: folders.* The handler opened every `view` path as a file and failed when the path was `src/`. The `view` command serves files and directories alike. The corrected handler takes the path from the `tool_use` content block, reads the contents when it is a file, and lists the contents when it is a directory.

*Gap two: oversized results.* The tool definition held `"max_characters": 10000`, yet whole files were returned. The author had assumed that the platform would trim them. This optional setting controls truncation for large files, but the application does the trimming while it runs `view`. We confirmed that our tool type is `text_editor_20250728`, because `max_characters` is compatible only with that version and later ones.

*Audit of the edit path.* We also rechecked `str_replace` against this input:

```json
{
  "command": "str_replace",
  "path": "primes.py",
  "old_str": "for num in range(2, limit + 1)",
  "new_str": "for num in range(2, limit + 1):"
}
```

The handler correctly pulls out the file path, the old text and the new text, performs the replacement in the file, and reports the result to Claude. No change was needed there.